`.claude-plugin/marketplace.json` is the file that makes it possible to host a Claude Code plugin marketplace, a curated collection where developers discover and install plugins. The file has to be properly formatted, at this path:

```
.claude-plugin/marketplace.json
```

Anthropic says that a git repository, a GitHub repository, or a URL with this file is all that hosting requires.